**Decision guide: work alongside Claude or schedule the task in Claude Cowork?**

A task in Claude Cowork can be handled in either of two ways. You can work alongside Claude, or you can let the task run on a schedule while you attend to other priorities. Two questions help you pick between them.

**Do you want to provide input?** If so, work alongside Claude. This is the option for tasks where you have something to contribute, such as a preference, a priority or a piece of background that you want Claude to take into account.

**Would you rather spend your attention elsewhere?** Let the task run on a schedule. Scheduling exists so that the work proceeds while you concentrate on something different. When the same work comes around again and again, set it up as a recurring task, which is a repeating task that Claude Cowork runs automatically on the schedule you prefer.

| Your situation | Option in Claude Cowork |
|---|---|
| You want a say in the work | Work alongside Claude |
| You need to focus on other priorities | Let the task run on a schedule |
| The work repeats and should start automatically | Set up a recurring task on your preferred schedule |

As an illustration, consider two people with jobs to hand off. One is shaping a piece of work and wants to weigh in on it, so working alongside Claude fits. The other needs the same job done regularly and has other things to handle at those times, so a recurring task fits.